Someone at a moving-quote calculator startup saves a spreadsheet as `review-notes/q3.csv` in the bucket that holds Claude data, and plans to shorten how long review material is kept.

Both moves deserve care with an Enterprise Frontier Safeguards (EFS) Amazon S3 bucket on Claude Platform. Every object whose name starts with `review-` expires, the spreadsheet included. Review files (cases, summaries, notices and the customer's responses) expire `ReviewExpiryDays` after being written or replaced: 2555 by default, up to 9999. Summaries use `TranscriptsExpiryDays` if that is shorter.

Expired, replaced or deleted files stay as noncurrent versions for the same number of days again, at most 3 for a summary. Deleting all versions removes a file at once.

A new number also applies to existing files, so lowering it can expire older files and remove earlier versions. It should exceed the case response time, which Anthropic provides, by at least 8 days, because files expire even mid-review.